The same tunnel and the same routes are kept when you rebuild hosts that lost their first host during certificate authority (CA) work on a Claude Enterprise MCP tunnel. Obtain new tokens, then set up a Docker Compose host while leaving out the **Create a tunnel and its tokens** part. In every case a revoked CA is off limits for the returning install. The restoring actions themselves are "add the cluster" for a cluster and "add each host" for hosts.